`stream_idle_timeout: nil` switches off the no-data limit that the Anthropic Ruby SDK places on a started Claude API stream. Supplying a number works too: it is read as seconds and replaces the default of 5 minutes. The option can go on the client or in a call's `request_options`. Removing the idle limit leaves any `timeout` you have set in force, so a stream that runs longer than that value still ends.

```ruby
anthropic = Anthropic::Client.new(stream_idle_timeout: nil)
```